**Porting a Claude Managed Agents setup from Python to Go and Java. Are the web tool fields still called `allowed_domains` and so on?**

The settings are the same, but each SDK follows its own casing. For the `web_search` and `web_fetch` entries of the agent toolset, the names map like this:

| Python | Java, PHP | C#, Go |
| --- | --- | --- |
| `allowed_domains` | `allowedDomains` | `AllowedDomains` |
| `blocked_domains` | `blockedDomains` | `BlockedDomains` |
| `max_content_tokens` | `maxContentTokens` | `MaxContentTokens` |
| `user_location` | `userLocation` | `UserLocation` |
| `permission_policy` | `permissionPolicy` | `PermissionPolicy` |

Your Java port therefore uses camelCase, as PHP does, and your Go port capitalizes the first letter too, as C# does. In C# and Go, `configs` and `enabled` likewise become `Configs` and `Enabled`. `max_content_tokens` still applies only to `web_fetch`, and `user_location` only to `web_search`.